After finishing the SPIRE quickstart, a developer building a weather briefing service has SPIRE Server and Agent running. The next step is authenticating to the Claude API, but no `/.well-known/openid-configuration` document exists to point Anthropic at.

The missing piece is the SPIRE OIDC Discovery Provider, the helper that publishes the discovery document and the trust domain's JWT signing keys. A default SPIRE install leaves it out, so it has to be added as a separate service alongside SPIRE Server.

In the `discovery` mode of Anthropic's Workload Identity Federation, Anthropic reads that document from a public HTTPS URL. Federation in this mode depends on the provider being both deployed and publicly reachable. For TLS, the developer can use the provider's built-in ACME support or place it behind a load balancer that terminates TLS.